Timeouts, rate limits, authentication failures and broken environment setup can end an eval case for a Claude-powered app before there is any model output to grade. Editing content does nothing for such cases. They are left out of the denominator when the score is computed, for as long as it takes to fix the code that runs the eval. When remaining failures in a stalled hill-climb are sorted by root cause, these belong to the harness / infra bucket.